# S3 Inventory and the key policy in an EFS storage bucket

An Amazon S3 bucket used as customer-owned storage for Enterprise Frontier Safeguards (EFS, in beta on Claude Platform) produces daily S3 Inventory reports, which Amazon S3 delivers into the same bucket. The bucket's default encryption uses a KMS key, and delivery of the reports depends on that key's policy.

In Anthropic's CloudFormation template, the key policy does two things. It lets your own AWS account administer the key. It also allows Amazon S3 to call `kms:GenerateDataKey` for this account and this bucket, which is the permission S3 Inventory needs for its daily deliveries.

A team that builds the resources with its own tooling has to reproduce this arrangement. The key must match the template's: single-region, symmetric, with rotation on, created in the bucket's AWS account and region, and carrying the template's policy. The S3 Inventory configurations and the bucket policy are copied from the template as well.

The Claude Console's **Test setup** check covers little of this. It skips the S3 Inventory configurations. It doesn't examine the key's policy or settings such as rotation, and confirms only that Anthropic can use the key through Amazon S3. In the bucket policy, it looks at just the two statements that refuse other setups' roles, so the part that lets Amazon S3 deliver the inventory reports goes unchecked.

Report delivery therefore rests on three unchecked pieces: the inventory configurations, the key policy, and the rest of the bucket policy. Whoever builds the bucket compares each of them with the template by hand.